**Q: Is there a worked example anywhere of measuring how slow a Claude-powered agent is? I'd like something I can actually run.**

Yes. The Claude Cookbook has a runnable notebook titled "latency optimization on the Claude API", located at https://platform.claude.com/cookbook/latency-optimization-latency-optimization. It builds a latency eval for a sample agent. Latency here means the time a model needs to process a prompt and generate its output, and the eval is what measures it. The sample agent is part of the notebook, so you can follow the steps on that agent and see how such an eval is put together before you write one for your own application.